One way of delivering events can't serve every MCP deployment: callbacks don't reach a client behind NAT, polling is a poor choice for a cost-sensitive client, and per-subscriber connections are beyond a serverless server. So a server may offer one, two or all three delivery options for a given event type, as long as it offers at least one, and the client SDK selects a usable one from that list. These options are the poll, push and webhook modes of MCP Events (Beta), none of which is required.